# Decision guide: which gateway setup does each Claude Code machine get?

A fleet that routes Claude Code through an LLM gateway rarely has one configuration. Sort the machines with these questions.

**Can company-account sign-in work at all?** It needs developers to reach the gateway through `ANTHROPIC_BASE_URL` and the gateway to accept your identity provider's tokens. Supported providers are Microsoft Entra ID, Okta, and other OpenID Connect providers that don't require a client secret. If so, the `inferenceIdpOidc` setting lets developers use company accounts in place of a gateway key.

**Is the machine on Claude Code v2.1.347 or later?** Earlier versions ignore `inferenceIdpOidc`. Leave their present credential, such as an `apiKeyHelper` command, in place until they update.

**Can a person sign in there?** On CI runners, self-hosted runners, and other machines where nobody can, omit `inferenceIdpOidc`. A CI runner gets `ANTHROPIC_BASE_URL` and a credential in its own environment.

**Does the developer use the desktop app?** Its gateway routing comes from its third-party inference configuration, a file you deploy through MDM in addition to managed settings.

**Is it WSL on a managed Windows machine?** The Windows managed settings reach WSL only with `wslInheritsWindowsSettings` set to `true`.

**Where do the sign-in settings go?** They go in one managed settings file or one device-wide MDM policy:

- With an existing device-wide MDM policy for Claude Code, add them to that policy, since it is then the only place Claude Code reads `inferenceIdpOidc` from.
- With a policy helper, add them to whichever MDM policy or managed settings file names the helper.